# File or environment: where a setting can live

A self-hosted Claude Managed Agents server reads settings from one YAML file, which is `compose.config.yaml` on Docker Compose and the Helm chart's `server.config` value on Kubernetes. It reads credentials from its environment. Most settings have both a key and an environment variable, but a few have only one home.

**Only in the file.** `inference.headers` and `inference.model_id_overrides` are maps. Neither has an environment variable, and neither has a default. YAML's typing rules apply to them, which matters for `inference.headers`, the headers added to every model call. Quote each fixed value, and write per-call values as `{ from: <source> }`:

```yaml
inference:
  headers:
    X-Canary: "true"
    X-Session: { from: session_id }
```

Without the quotes, YAML wouldn't read `true` as text, and the server would refuse to start.

**Only in the environment.** `store.credentials_encryption_key` is supplied as `CMA_STORE__CREDENTIALS_ENCRYPTION_KEY`. With `store.backend: postgres`, it encrypts the credentials stored in the database, and it is 32 random bytes in base64. If your only copy is lost or overwritten, the credentials that it encrypted are gone too.

**Can you skip the key?** `store.allow_unencrypted_credentials` lets the server start without one and store credentials in plain text, but a key remains necessary when any of these holds:

* The database has had a key at any time.
* The server runs on Docker Compose.
* `git.allowed_hostnames` is set.
* OAuth credentials are stored and no secret manager is in use.

On Kubernetes, the Secret that holds the server's keys must include a `CMA_STORE__CREDENTIALS_ENCRYPTION_KEY` entry. An empty entry satisfies that requirement.